**Where's the "share with everyone" option in the Claude plugin share dialog? I only see a way to add individuals.**

That option doesn't exist. On Claude Team and Enterprise plans, **Share** reaches only members of your own organization, and it has no setting that covers the whole organization at once. When everyone should have a plugin you made, use **Publish to org** instead. Publishing places the plugin in your organization's library, and an Owner then decides who can find and install it from there.